Before approving a webinar-archiving project, an engineering manager named Tobias asks a plain question: how many bytes does a single full-HD frame take before any encoding?

For a 1920x1080 frame from the Zoom Windows Meeting SDK, the answer is 3,110,400 bytes. The SDK's raw video format is YUV420 (I420), which stores brightness in a Y plane and color in two smaller planes called U and V. The raw video capture guide in the Zoom plugin for Claude works the numbers through. The Y plane covers every pixel, so it is 1920 * 1080 = 2,073,600 bytes. U and V each cover half the width and half the height, 960 * 540 = 518,400 bytes apiece. Adding the three gives 3,110,400, the same result as 1920 * 1080 * 1.5. Tobias can use that per-frame figure as the starting point for sizing buffers.